What an administrator configured for an organization is not always what Anthropic's platform enforces. Four things sit between the two: regulatory restrictions such as HIPAA, rules on feature availability, defaults tied to the organization type, and inter-feature dependencies. To see the result once all four are applied, call the Compliance API at `GET /v1/compliance/organizations/{org_uuid}/settings`. That call, the effective organization settings endpoint, reads one linked organization of your parent organization per request.